Impel's dealer roleplay agent, built with Claude, runs custom tracks from sales through support and speaks via speech-to-text and text-to-speech. It opens in character as a dealer, for example: "I've got about 30 minutes before I need to jump into a floor meeting, so let's make this count. I'm Derek". According to Anthropic's case study on the automotive AI company, the agent scores each session on objection handling, rapport, product knowledge and next steps, then sends the scorecard by direct message in Slack.